**I figured the most powerful login would be safest for creating vaults and memory stores with Terraform. Should I just use my org admin profile?**

Managed Agents resources such as `anthropic_beta_vault` and `anthropic_beta_memory_store` need a credential that acts in one workspace, so the organization-level login is the wrong kind. On the Claude API, the beta Anthropic provider accepts four options:

- a plain `ant auth login`
- a federation profile with the `workspace:developer` scope
- a workspace-scoped API key
- an unscoped API key with `workspace_id` set (provider 0.2.0 and later, and not an Admin API key)

Prefer the login at a terminal and the federation profile in a pipeline. Use an API key only if neither of those works.